**What to keep before returning a tool result to Claude on Amazon Bedrock**

After your code runs a tool that Claude requested on Amazon Bedrock, the output goes back to Claude in a ToolResult message, and that step requires an identifier from the original request. Extracting only the tool's name and arguments from Claude's response is therefore not enough. Save the unique identifier from the `toolUse` content part as well; the field that holds it is `toolUseId`.